**Q: I set up an alert for when Claude Code wants approval in my terminal, but it comes late, or seemingly never while I'm typing. What's going on?**

You're seeing the normal timing of the `permission_prompt` type of the `Notification` hook event. It fires when Claude needs you to approve a tool use or a sandboxed command's network request; in terminal sessions the network-request case requires Claude Code v2.1.246 or later. In a terminal, it fires once you've gone about six seconds without typing. The timer starts when the prompt appears, and every keystroke pushes it back.

For a hook that runs the moment Claude asks for permission to use a tool, register it on the `PermissionRequest` event instead of `Notification`.